In her first week at a logistics company, Hana reads an old wiki page telling developers to register the internal plugin catalog in Claude Code by hand. Her IT administrator says the company now sets that up centrally, and she isn't sure whether she still has a step to do.

She doesn't have to add it. A marketplace is a catalog of plugins, and a private one sits in a repository that needs credentials to clone. Ordinarily a user adds it with `/plugin marketplace add` in a session or `claude plugin marketplace add` in the shell. When an organization registers the marketplace for its users through managed settings, the user doesn't add it.

Hana can go on to install a plugin using the name the marketplace registered under:

```text
/plugin install <plugin>@<marketplace>
```